Latency is a side effect of several Claude API cost levers. Batch processing adds it above all, and re-running failed tasks at higher effort adds it too. A saving in dollars can therefore come with a slower response. When an application cares about both cost and response time, the seconds should be measured and reported right beside the dollars.